**Q: Old top performers are slipping. Anything in Automations.app's Search Console Skills plugin to triage them?**

The relevant skill is `sc-content-decay-portfolio`. Per the plugin's Claude marketplace listing, it builds a queue for previously strong content, organized around three actions: refresh, maintain or investigate. It draws on two inputs. One is longitudinal Search Console evidence, which means data followed over time, and the other is editorial context. Content decay is also the first topic named in the plugin's overall description of its 12 Search Console SEO operations skills.